**Our Claude apps gateway sits behind an internal load balancer on AWS, yet Claude Code's `/login` says the host resolves to a public address. How can that be?**

The full error is `Gateway hosts must be on your organization's private network; <host> resolves to the public (or unrecognized) address <ip>`. It means the gateway name resolves to at least one public address, and the private-network check in `/login` requires every resolved address to be private. An internal Application Load Balancer (ALB) can still fail this check when it is dual-stack, because it publishes AAAA (IPv6) records in a public range.

There are two fixes for Claude apps gateway on AWS. Create the ALB with `--ip-address-type ipv4`, or serve a separate internal-only DNS name that has no public AAAA record.